**Categories excluded from server-side fallback**

Server-side fallback is one of the Claude API's ways to retry a refused request on another model. It does not cover every refusal category: some are excluded, and it never retries those. A refusal in an excluded category returns to the application even when fallback is set up correctly. The category appears in `stop_details.category`. Among the likely causes of a refusal despite fallback, this one ranks second, after the case where every model declined.